Supplying custom video to a Zoom Video SDK session on Windows means handling five events: initialization, a property change, the start of sending, the end of sending and uninitialization. The Zoom plugin's Send Raw Video example handles them in a C++ class named `VideoSource`, declared after including `zoom_video_sdk_interface.h` and invoking the macro `USING_ZOOM_VIDEO_SDK_NAMESPACE`. Its overrides `onInitialize`, `onPropertyChange`, `onStartSend`, `onStopSend` and `onUninitialized` come from the base it inherits, `IZoomVideoSDKVideoSource`.

```cpp
class VideoSource : public IZoomVideoSDKVideoSource {
```